# Design note: how beta accessors in the Anthropic Rust SDK map to HTTP paths

The chain of accessors in the Anthropic Rust SDK (anthropic-sdk-rust) does not always spell out the URL. Anyone matching request logs to Rust calls should know where the two agree and where they differ. All the methods here are under `client.beta()`.

Compliance review cases follow the chain segment by segment. `client.beta().compliance().review().cases()` uses `GET /v1/compliance/review/cases` for `list(CaseListParams)`, `GET /v1/compliance/review/cases/{case_id}` for `retrieve(CaseRetrieveParams)` and `POST /v1/compliance/review/cases/{case_id}/respond` for `respond(CaseRespondParams)`. The latter two return `BetaComplianceReviewCase`, and `list` returns `Page<BetaComplianceReviewCase>`.

The organization accessor is singular while the path is plural. `client.beta().organization().retrieve(OrganizationRetrieveParams)` sends `GET /v1/organizations/me`, which ends in the literal `me`, and returns `BetaOrganization`.

Federation is two accessors in Rust and one underscored segment in the URL. `organization().federation().issuers()` has the base path `/v1/organizations/federation_issuers`, and `organization().federation().rules()` has `/v1/organizations/federation_rules`. Both share one layout, where the ID is `{federation_issuer_id}` or `{federation_rule_id}`:

| Method | Issuer params | Rule params | Request |
| --- | --- | --- | --- |
| `create` | `IssuerCreateParams` | `RuleCreateParams` | POST base path |
| `list` | `IssuerListParams` | `RuleListParams` | GET base path |
| `retrieve` | `IssuerRetrieveParams` | `RuleRetrieveParams` | GET base path plus ID |
| `update` | `IssuerUpdateParams` | `RuleUpdateParams` | POST base path plus ID |
| `archive` | `IssuerArchiveParams` | `RuleArchiveParams` | POST base path plus ID plus `/archive` |

Results are `BetaFederationIssuer` and `BetaFederationRule`, with `list` returning `Page<BetaFederationIssuer>` or `Page<BetaFederationRule>`. Neither accessor has a delete method.

Updates use POST rather than PUT or PATCH. That holds for issuers and rules, and equally for the organization's API keys and external keys, whose `update` methods post to the key's own path.